Porting a live-caption tool from JavaScript to Python, a student copies the transcript function's three arguments straight across and wonders whether that is right. It is not. In the RTMS SDK quickstart of the partner-built Zoom plugin (anthropics/knowledge-work-plugins), the two Zoom RTMS SDKs, which receive meeting media, give the transcript callback different signatures. JavaScript passes `(data, timestamp, metadata)`, while Python passes `(data, size, timestamp, metadata)`, with an extra `size` in second place. Python also attaches callbacks to an `rtms.Client()` with decorators and decodes the text with `data.decode('utf-8')`:

```python
client = rtms.Client()

@client.onTranscriptData
def on_transcript(data, size, timestamp, metadata):
    text = data.decode('utf-8')
    print(f'[{metadata.userName}]: {text}')

@client.onJoinConfirm
def on_join(reason):
    print(f'Joined: {reason}')

@client.onLeave
def on_leave(reason):
    print(f'Left: {reason}')
```

The join and leave callbacks each take a single `reason` argument.